**`@Claude connect`**

`@Claude connect` is the Slack message that gets a pairing code for Claude Tag, the code that links a new Slack workspace to a Claude organization. Send it in a channel of the new workspace with no other text:

```
@Claude connect
```

It can be a new top-level message or a message in a thread where Claude isn't already working. Choose a channel that belongs to just that workspace, because Claude can decline to reply in guest and shared channels. Paste the returned code into the pairing dialog.